**Focused scopes in the Claude Security plugin**

A focused scope is one area of a repository, such as the API layer or the authentication code, that the Claude Security plugin for Claude Code offers as the target of a vulnerability scan. On a large repository, pick one of these scopes so that you scan a single area at a time and not the whole tree. The run sizes itself to your choice. Afterward, the coverage section of the report states which parts were examined and which were not. A different area can be scanned at any time.